**Funnel in the Claude Marketplace**

Funnel is a plugin in the Claude marketplace on claude.com. Its tagline there is "Cross-channel marketing analytics across 600+ connectors". Cross-channel analytics means looking at several advertising and sales platforms together instead of one at a time.

Funnel's listing describes the plugin as bringing all of a user's marketing data, semantics and business context to Claude in one trusted integration. Eight platforms are named: Google Ads, Facebook Ads (Meta), TikTok Ads, LinkedIn Ads, Google Analytics, Microsoft Advertising (Bing Ads), Shopify and HubSpot. The listing adds that 600+ other platforms are covered as well.

Three sample questions show what a marketer might ask Claude through the plugin:

- "Compare my spend, CPA, ROAS, and revenue across all my marketing channels in the last 6 months"
- "How am I pacing towards my budget and revenue target?"
- "Which campaigns generated the most HubSpot pipeline?"

In the first question, CPA stands for cost per acquisition and ROAS for return on ad spend. The questions differ in kind: the first compares channels over a stated period, the second checks progress against targets, and the third ranks campaigns by a result recorded in one named platform. According to the listing, users get the answers right where they do their work.

The plugin lists 24 tools. Thirteen of them, just over half, have names that begin with the prefix `measurement_`, and the remaining eleven do not carry that prefix.